Five rounds of prompt work on a wedding-toast drafting app ended with a test score slightly above where it began. The developer, who used `/claude-api hillclimb` to iterate on the Claude API app against a fixed eval, would like to call it a win and open a pull request.

The final report first checks whether the gain is real. The test score comes from held-out cases that were never read while iterating. The difference between baseline and winning round counts as within noise of zero if the two confidence intervals overlap, or if a paired test over cases isn't significant. When either is true, the report says so plainly and recommends not merging. A statement such as "this didn't move the needle, here's what I'd try with more budget" serves the app's owner better than a marginal gain dressed up as progress.